**When Bedrock rejects Claude Opus 5.6 requests over retention**

Requests to Claude Opus 5.6 are refused by Amazon Bedrock when two conditions hold together: the account's data retention is off, and the account has no confirmation for zero data retention. An account in that state can satisfy the model's requirement by enabling 30-day retention. To do that, find the Claude Opus 5.6 card among AWS's Anthropic model cards and work through its instructions.